`roles/claude.admin` is the only predefined IAM role that allows a call to the usage endpoint of the legacy Usage and Cost API on Claude Models on Google Cloud (Anthropic managed). That endpoint is the sole part of the API available on the platform. It is called through the organization-level base URL, with Google Cloud credentials replacing the Admin API key. Cost data comes from the Usage and Cost Analytics API (beta) or the Cost page in the Claude Console.